**We push a Google credentials file to our laptops for Claude Desktop. On one machine the error message mentions the credentials file itself. Has the credential expired?**

Check for the file's presence before you look at expiry. In Claude Desktop on 3P with Claude Models on Google Cloud (Anthropic managed), an error that names the credentials file calls for confirming that a file exists at that path on the device showing the error. If you configured the provider in the Enterprise Admin Console, the path must exist on every device. Expiry has its own check: for HTTP 401 or for missing or expired credentials, verify that the credential in the file, or the one it points to, is still valid.